**Briefing: securing the environment around AI agents at Block**

**Speaker and date.** These views come from Bradley Axen, who leads AI capabilities at Block, in an Anthropic interview published October 8, 2026.

**The problem on employee machines.** Axen finds it surprising how many things an employee can do on a laptop when not paying attention. These are things one assumes humans won't do because they know not to. He said this pushes Block in interesting directions.

**His expectation.** Axen thinks a lot of the future of work is remote workstations. His main reason is that they are easier to secure. He added that they help with other problems LLMs have, such as filling up disk space.

**Default posture.** A big part of Block's security story, in Axen's account, is building systems that are secure by default. His example was a network allow list, which permits only what is listed, in place of a deny list, which blocks only what is listed. He said measures like this stop the worst kinds of problems.

**Checks that need no model.** Block also tries to take as much as it can out of the model loop. A lot of its security guardrails are, in Axen's words, "really cheap, efficient checks that run without the model needing to be involved." Block builds them into the interfaces people use for work. A check is sometimes only a regex, and Axen said smaller classifiers are increasingly part of the mix.